Before his analytics team adopts a new integration, a data team manager likes to see how much ground it covers. His question this time is whether connecting the team's Mixpanel account to Claude offers only a query box or something broader.

The Mixpanel connector for Claude is broader: it provides 20 tools. Seven of them deal with projects, events and properties, such as Get-Projects and Edit-Event. Three handle tags, two handle issues, and one, Get-Lexicon-URL, concerns the Lexicon URL. Queries have two tools, Get-Query-Schema and Run-Query, while reports have Get-Report. Three tools cover dashboards, and Get-User-Replays-Data covers user replays data. The full list of names is published under "Tools" on the Mixpanel listing in the Claude marketplace on claude.com, where he can review it before selecting "Add to Claude."